The τ-bench setup guide in anthropics/cwc-workshops tells Claude Code what to do when `python3` is neither 3.12 nor 3.13. Before installing anything new, it should list the interpreters the user already has and pick whichever meets the constraint with the fewest workarounds:

```bash
which -a python3
uv python list
pyenv versions
```

If none qualifies and a new interpreter is downloaded, it should be verified with `python3.12 --version` before anything is built on it. OS security policy, corporate endpoint tooling or quarantine flags can block downloaded binaries, and the resulting SIGKILL (exit 137) gives no explanation.